An operations engineer at a podcast-hosting company finds an unfamiliar `svac_...` ID in a usage report. She checks the service accounts her team created and queries the Admin API, and the ID turns up in neither place. The company runs a show-notes agent on Claude Managed Agents (beta).

The ID most likely belongs to an Anthropic-managed service account. Anthropic creates one in every workspace where Managed Agents sessions run. It doesn't appear in the list of service accounts you create, and the service account endpoints of the Admin API leave it out of their results.

In the legacy Usage and Cost API's usage report, it shows as `service_account_id` for sessions started with a workspace key or by a deployment. She can find it in the Claude Console, where the **Account** filter on the **Usage** page lists it by ID.